**Q: What is elicitation in MCP?**

Elicitation is a feature of the Model Context Protocol (MCP) that lets a server pause in the middle of a tool call and ask the user for structured input. The client draws the question as a native form, so no iframe or HTML is involved. Once the user fills in the form, the server continues the tool call with the answer. Anthropic's `mcp-server-dev` plugin documents the feature in a reference file of its `build-mcp-server` skill, whose main example is a `delete_all` tool that stops to ask "Delete all items? This cannot be undone." before it deletes anything.